Rafael runs a small online shop and has a scheduled task in Cowork, part of Claude Desktop, that summarizes orders. He often glances at the newest result on a busy morning and wants a reminder to read it properly later. He also wants a warning before a link inside a live artifact sends him out to his browser.

Claude Desktop v1.26832.0 (2026-08-06) added both to Cowork. Scheduled tasks in the sidebar gained a ⋮ menu, which includes Mark as unread for the latest run, so Rafael can flag the summary and return to it. Links in a live artifact gained a confirmation that appears before the link opens in the browser. That confirmation has a "Don't ask again" option that works per site, so he can skip the question for his supplier's site and keep it for others.